**Choosing whether members must confirm connector calls in Claude Enterprise**

Two connector permission levels on a Claude Enterprise custom role give members every tool on a connector, and they differ in confirmation. To have members confirm each call, pick "Needs approval." To let members set their own approval to "Always allow," pick the level of that same name, "Always allow." The choice is made in a dropdown on the connector's row. Those rows, one for each connector the organization has added, sit beneath an All connectors row on the role's Connectors tab.